**Finding out about a rival's price change from a customer**

Elena, who runs go-to-market at an e-commerce analytics company, learned of a competitor's repricing when a prospect mentioned it. Her calendar reminder to recheck their site gets ignored.

A scheduled task in Claude Cowork does the checking. She can ask Claude to set one up, or open Scheduled in the sidebar. Having already saved her own `/competitor-comparison` skill from an earlier comparison, she asks:

```
Set up a scheduled task for the 1st of each month: run /competitor-comparison against the competitor's public pages and the sources in this folder, refresh the Excel matrix, and draft a summary of what changed for me to post to #competitive.
```

One condition applies because the task uses a folder on her computer: the computer has to be on and awake, with the Claude desktop app open, so that Claude can access the folder.